Amara is wiring saved notes into a Claude-based coding tutor she is building in Python. She assumes the agent needs two separate operations, one to list what it has saved and another to open a particular note.

One command of Claude's memory tool (`memory_20250818`) covers both. The tool stores files under `/memories` and is implemented client-side, and its `view` command works on directories as well as files. In the Claude Cookbook memory tutorial (May 22, 2025), which used Claude Sonnet 4.6, viewing the directory returned a listing:

```
view /memories
Directory: /memories
- review.md
```

Viewing a file returned its contents with line numbers:

```
view /memories/review.md
   1: # Code Review: Multi-threaded Web Scraper
   2: 
   3: ## Issue
```

The path decides the result: a directory path yields the file names, and a file path yields numbered text.